**Claude Code MCP servers on an SSH remote**

*Experienced Claude Code user here. I define MCP servers in `~/.claude.json` and in a project's `.mcp.json` on my workstation. Does Claude Desktop sync those when I open an SSH session?*

It doesn't sync either file's servers. For an SSH session, where Claude Code runs on a remote machine, MCP (Model Context Protocol) servers from your computer's `~/.claude.json` or a project's `.mcp.json` have to be set up on the remote side.

Add each server to the same file on the remote machine, install the commands the servers run on that machine, and start a new session. Servers in `claude_desktop_config.json` are handled differently: Desktop sends their arguments and `MCP_` environment variables over.